`"premium"` and `"standard"` are the Azure Key Vault `sku` values to look for when choosing a key type for Claude's customer-managed encryption keys (CMEK). A `"standard"` vault supports only software-protected RSA keys (`--kty RSA`, 3072-bit or larger). A `"premium"` vault supports that type and adds two hardware-protected ones: 256-bit AES (`--kty oct-HSM`) and RSA of 3072 bits or larger (`--kty RSA-HSM`).